**Giving a colleague tenant-level access**

To give a colleague tenant administrator access in Claude for Government, you first find them by name or email address. Anyone in your tenant with an active account can be found this way, whatever their role. The search field is in the **Add admin** section of the tenant admin portal's Admins page. Once the colleague is selected from the results, **Grant admin** followed by a confirmation completes the step.